A menu-writing tool for restaurant chains exports customer labels through a spreadsheet, which mangles some of them. The developer knows the Claude API refuses these requests and wonders whether the tool's cloud routes let them slip by.

The labels are user profile IDs, the `uprof_` values that attribute a request to one end customer. Four platforms check the ID on every request: the Claude API, Claude Platform on AWS, Claude Models on Google Cloud (Anthropic managed), and Microsoft Foundry deployments hosted on Anthropic. When the check fails, each returns a `400` error whose type is `invalid_request_error`. A malformed ID is one cause.

On any of those routes, the developer treats that error as a prompt to inspect the stored ID. Amazon Bedrock and Claude Models on Google Cloud (Google managed) aren't in this group, so their ID checking has to be looked up separately.